**Deprecated on two Claude models, removed on later ones**

A developer maintaining an integration on the 4.6 models may wonder whether a fixed thinking budget is still the right approach. It is not, although the parameter has not been taken away there. For Claude Opus 4.6 and Claude Sonnet 4.6 the Claude API marks it as deprecated only, and `"thinking": {"type": "adaptive"}` (adaptive thinking) is the mode to choose. Changing now also avoids a 400 error after a move to Opus 4.7+ or Sonnet 5+, which have dropped `budget_tokens` entirely.